**Q: We're an independent RIA. How much configuring would we face before Claude for Financial Advisors is useful, and does it help with our records?**

Anthropic says the Claude for Financial Advisors plugin comes already configured for an independent practice such as a registered investment advisor (RIA) firm. In its description, the connectors, workflows and approval steps a firm needs are ready on day one, and a guided path helps every advisor learn to use it. On records, Anthropic's claim is that workflow activity can be documented to support your firm's recordkeeping and oversight. Audit logs specifically come with the Enterprise plan, which Anthropic recommends for RIAs.